**Thread 404s again straight after a replay**

*Huge conversation. I recreate the Claude message thread, the create succeeds, and the next continue 404s again. Every time. What now?*

The API might be unable to store that conversation, and a very large one is an example. With message threads (beta, `message-threads-2026-08-12`), the remedy is to send the conversation without the `thread` field.

The SDK thread helper makes that switch if you create it with `unsupported_request_behavior` set to `continue_unthreaded`. The option is named `unsupportedRequestBehavior` in TypeScript, Java and PHP, and `UnsupportedRequestBehavior` in Go and C#. The value is `:continue_unthreaded` in Ruby, `CONTINUE_UNTHREADED` in Java, `ContinueUnthreaded` in C# and `BetaMessageThreadUnsupportedRequestBehaviorContinueUnthreaded` in Go. Without that setting, the helper resends the full conversation in a new create request on each turn.